**Q: We build AI and also deploy it. A colleague says the claude-for-legal assessment keeps those two sets of duties apart. True?**

A: True, when `AI role` under `## Company profile` in the AI Governance plugin's `CLAUDE.md` is `Both`, meaning provider/builder and deployer. The `aia-generation` skill then requires Section 6 of the AI impact assessment to include a provider-vs-deployer mapping table for each regime:

```
| Obligation | As provider | As deployer |
|---|---|---|
| [specific obligation, pinpoint cite] | [what applies / does not apply / with what carve-outs] | [what applies / does not apply / with what carve-outs] |
```

The skill's reason is that most regimes impose materially different obligations on providers and deployers, so one undifferentiated list misses obligations and conflates risks.